Reusing last year's paperwork worries a staff attorney. The old stock award approval had a special condition and different numbers, and he does not want stale details to slip into the new one.

The written-consent skill, from the corporate-legal plugin in Anthropic's claude-for-legal repository, addresses this in Step 2 once a precedent has been selected from a connected consents repository. The precedent is the prior consent that serves as the base for the draft. The skill tells Claude to read it and extract four things: the resolution language, the recital structure (the background statements), the authorization language, and any specific conditions or carve-outs.

Claude is then told to note any differences between the prior action and the current one that will need to be updated in the draft. Drafting in house format follows in Step 3.